Editing one model string looks like the whole job when a developer upgrades to a current Claude model for savings, but three tasks remain. The code has to be adjusted for the new model's breaking changes. The prompt surface (prompts, skills, tool descriptions) needs another audit. Effort has to be swept again, with the new model's own default as the starting point. Together these make the upgrade a migration, and it should be planned as one.